**Reviewing a colleague's Go code for Claude batches. There are empty structs like `anthropic.MessageBatchGetParams{}` after the batch ID everywhere. Can I clean those out?**

Leave them in. In the Claude Go SDK, every service method on `client.Messages.Batches` takes a params struct after the batch ID, even when the struct is empty. The argument is part of the call's shape, and each method has its own type:

```go
batch, err = client.Messages.Batches.Get(ctx, id, anthropic.MessageBatchGetParams{})
stream := client.Messages.Batches.ResultsStreaming(ctx, id, anthropic.MessageBatchResultsParams{})
canceled, err := client.Messages.Batches.Cancel(ctx, id, anthropic.MessageBatchCancelParams{})
```

An empty literal simply means that no options are being passed. Your colleague wrote these Message Batches API calls correctly.